**Test plan for a module that wraps on-demand compaction**

*Scope:* code that calls on-demand compaction on the Claude API (beta `compact-2026-09-04`, field `"compaction": {"type": "summarize"}`). The feature asks the model to summarize messages already sent and returns the summary as a signed block.

**Group 1: request construction.** Give the builder a saved request that contains each field below and assert that the field is absent from the compaction request.

- `output_config.format`
- `stop_sequences`
- `tool_choice` of type `any`
- `tool_choice` of type `tool`
- `output_config.task_budget.remaining`

The API rejects a compaction request that carries any of the first four. The fifth needs an extra test, because it returns a 400 on the compaction request and also on each ordinary request that carries the `compaction` block.

**Group 2: success.** Feed the parser a response with `stop_reason: "compaction"` and content made of a single signed `compaction` block. No other block accompanies it, so the parser should not look for text beside the block.

**Group 3: HTTP 200 without a summary.** The status code alone cannot mark success. When no summary could be written, the API still answers 200, `content` is empty, and `stop_reason` comes from the summarization call itself:

```json
{"content": [], "stop_reason": "end_turn"}
```

Write one case per value and assert that the history stays intact.

| `stop_reason` | Meaning |
|---|---|
| `max_tokens` | The summary was cut off |
| `model_context_window_exceeded` | The summarization prompt had no room |
| `end_turn` | No text was produced |
| `refusal` | Also possible, with no block |
| `tool_use` | Also possible, with no block |